**Q: The Financial Summary on the S&P Global skill's equity research tear sheet shows three years, so I assume it only fetches three years of financials?**

No, it fetches four. For the Equity Research Tear Sheet, the tear-sheet skill in the S&P Global plugin (anthropics/financial-services) queries the last 4 fiscal years of revenue, gross profit, EBITDA, net income, EPS, free cash flow, total debt, and cash and equivalents. The Financial Summary then displays 3 of those years. The earliest year is used for one purpose only: computing year-over-year growth, since the first displayed year needs a prior year to compare against. The skill's own wording is "pull 4 years; display 3; use the earliest year only for YoY growth computation."